**Q: A friend at another university uses a Claude feature that I can't find in my Claude for Education account. I thought every student got the identical set of features. Is something broken?**

Not necessarily, because the feature set is not guaranteed to be the same everywhere. In Claude for Education, your university's organization decides which Claude services and features you can access in your account, and it may choose to limit certain functionality. Two students at different universities can therefore end up with different options if their organizations made different choices. To learn whether the feature you are missing was limited on purpose, ask your university's Claude for Education administrator, who is the contact Anthropic encourages for questions about your account.